**I set the path pattern `/docs` on a Claude Tag allow entry, assuming it was a prefix. Why does `/private/docs/plan` match too?**

Path patterns aren't anchored. In the Claude Tag API (beta, for Claude Enterprise organizations), each item in a domain entry's `match.path_patterns` is an RE2 regular expression that may match at any position in the path. Your `/docs` therefore selects `/docs`, `/docs-old` and `/private/docs/plan` alike. Put `^` in front to tie the match to the start of the path:

```json
{"path_patterns": ["^/docs/"]}
```

This version selects paths beneath `/docs/`. Because of the trailing slash, a request for `/docs` itself doesn't match it.